Agent Builder is the skill in the Nimble plugin for Claude that lets users create, refine and publish reusable extraction agents for recurring data needs. An extraction agent here is a reusable extractor that pulls structured data from websites. The skill searches existing agents first. It supports interactive testing with schema previews, and it can generate batch scripts for large-scale runs, which the Claude marketplace listing puts at 50+ items.